`always_ask` is the policy to set on any tool that you would not let an untrusted end user run without review in Claude Managed Agents (beta). The reason lies in how `auto` works: end-user input that you relay in `user.message` events is counted as your intent, so it can lead the server to allow a call. With `always_ask`, each call to that tool waits for your approval.

```python
{"name": "bash", "permission_policy": {"type": "always_ask"}}
```